Attaching several images does not, according to the QuickDesign skill, tell the generation model how to use them. For that reason Claude checks, before running a QuickDesign image or video generation, that each reference it attached appears in the prompt under its `@ImageN` label, where N is the image's position in submission order. If a subject photo and two product photos are attached, the prompt must mention `@Image1`, `@Image2` and `@Image3`. This check is one item on the pre-generation checklist of the skill's multi-reference pattern guide in anthropics/claude-plugins-community.